**Break a call on purpose before the full eval run**

One check on a new eval for a Claude application is to make an API request fail deliberately and see how the failure is stored. If the case is recorded as `grade: 0`, the runner is treating an outage as though the app had answered badly, and it needs fixing before you pay for every case. The correct record for an API error is `status: error`.